Passersby read "TONIGHT: DOUBLE FEATURE WITH LIVE" on a cinema's digital marquee, and nothing more. The agent that updates the sign validated the function arguments first, and they passed, so the developer assumed the request was whole.

The agent uses `claude-sonnet-5-6` on the Claude API with strict tool use (`strict: true` on the tool), a part of structured outputs that holds a tool's input to its schema. Matching that schema doesn't prove a call finished. When a response ends at a stop sequence, a refusal, or the context window limit, it can keep a cut-off call as long as the call matches, and a value inside can be incomplete. Half a sentence is still a string.

The reliable test is the stop reason: execute the sign tool only on `stop_reason: "tool_use"`.